**Writing UI copy for Claude sign-in failures. What should the screen say for `access_denied`?**

Say that the sign-in didn't complete, keep the wording neutral about the cause, and offer another way to log in. Something like "Signing in with Claude didn't complete. Choose another way to log in." fits.

The neutral wording matters because `access_denied` on the redirect covers two situations: the person declined the request, or the person can't approve it. Don't assume the first. Someone in the second group might have had no choice, and some people can't approve any sign-in request at all, so a screen offering only a "try again" button would leave them stuck. Signing in with Claude is a Beta Service, and its behavior can change during the beta.